**Writing Python Tests for an Opus Name Resolver**

A command-line tool accepts a nickname such as "opus 4.7" and returns a Claude API model ID plus an optional notice. The Opus family has enough special cases to deserve its own tests. The lookup table under test is plain Python:

```python
OPUS = {
    "opus":     ("claude-opus-5-6", None),
    "opus 5.6": ("claude-opus-5-6", None),
    "opus 5.5": ("claude-opus-5-5", None),
    "opus 5":   ("claude-opus-5", None),
    "opus 4.8": ("claude-opus-4-8", None),
    "opus 4.7": ("claude-opus-4-7", None),
    "opus 4.6": ("claude-opus-4-6", None),
    "opus 4.5": ("claude-opus-4-5", "deprecated, retires 2027-01-22; suggest claude-opus-5-6"),
    "opus 4.1": (None, "retired; suggest claude-opus-5-6"),
    "opus 4":   (None, "retired; suggest claude-opus-5-6"),
    "opus 4.0": (None, "retired; suggest claude-opus-5-6"),
}

def test_unversioned():
    assert OPUS["opus"][0] == OPUS["opus 5.6"][0] == "claude-opus-5-6"

def test_opus_5_is_exact():
    assert OPUS["opus 5"][0] == "claude-opus-5"

def test_deprecated_warns():
    assert "2027-01-22" in OPUS["opus 4.5"][1]

def test_retired_has_no_id():
    assert all(OPUS[n][0] is None for n in ("opus 4.1", "opus 4", "opus 4.0"))
```

The first test confirms that plain "opus" and "opus 5.6" share one ID. The second guards against an easy mistake, which is reading "opus 5" as a request for the newest 5.x release. Claude Opus 5 is a distinct model, just as Opus 5.5, 4.8, 4.7 and 4.6 each keep their own IDs.

The third test covers deprecation, the status of a model that is retiring soon. Claude Opus 4.5 still resolves to `claude-opus-4-5`, and the user is told the retirement date and pointed to `claude-opus-5-6`. The fourth covers retirement: Claude Opus 4.1 and Claude Opus 4 are no longer available, so the tool offers `claude-opus-5-6` in their place.

These statuses hold on the Claude API, Claude Platform on AWS, Claude Models on Google Cloud (Anthropic managed) and Microsoft Foundry. A tool that targets Amazon Bedrock or Claude Models on Google Cloud (Google managed) has to follow that platform's schedule.